A university IT group supports researchers, lecturers and office staff, and each person needs slightly different Claude Desktop on 3P settings. The group has been hand-editing configuration on every laptop, and the edits keep drifting.

`bootstrapUrl` ("Bootstrap config URL", a string, since version 1.10628.0) replaces that routine. It points to an HTTPS endpoint that returns a per-user JSON config overlay, so the group's server can answer with settings for the specific person.

```json
{ "bootstrapUrl": "https://config.example.edu/claude/bootstrap" }
```

Values from the response override local settings and become read-only, which ends the drift for anything the server returns.

The key is MDM only. It can be set in an MDM (device management) profile or the local configuration file, the app ignores it in a bootstrap server's response, and it is not available in the Admin Console.